`BedrockMantleBackend.fromEnv()` is the only call that makes the Java SDK read the environment for Claude in Amazon Bedrock (the `bedrock-mantle` endpoint). It uses the default AWS Region provider chain, and that chain also looks at your AWS config file and EC2 instance metadata. Pass the result to the client builder as its backend:

```java
import com.anthropic.bedrock.backends.BedrockMantleBackend;
import com.anthropic.client.AnthropicClient;
import com.anthropic.client.okhttp.AnthropicOkHttpClient;

void main() {
    AnthropicClient client = AnthropicOkHttpClient.builder()
        .backend(BedrockMantleBackend.fromEnv())
        .build();
}
```